# Design note: which parts of Claude Code the Bash sandbox covers

Bash sandboxing in Claude Code applies operating system limits to Claude's shell commands. Claude acts through tools, so the tool that carries out an action largely determines whether the sandbox applies.

## Inside the sandbox

Three tools run shell commands, and sandboxing covers commands from all of them:

| Tool | What it does |
| :- | :- |
| Bash | Runs shell commands such as builds and tests |
| PowerShell | Runs PowerShell commands, if you turn on the PowerShell tool |
| Monitor | Runs a background command and streams its output to Claude |

The limits pass down to any program that one of these commands starts. Subagents share the same sandbox.

## Outside the sandbox

Built-in file tools such as Read, Edit, and Write involve no shell command. Claude Code runs them itself, so the sandbox places no limit on them. Your permission rules and permission mode determine which files they may read or change. The same file change can therefore fall on either side of the line: made with Edit, it is governed by permissions, and made with a shell command such as `sed`, it runs in the sandbox by default.

Command hooks and local MCP servers also sit outside, and they have the same access that you do. Any command you exclude from the sandbox runs outside it too.

## Being inside doesn't hide your files

A sandboxed command can, by default, read most of your files, many credentials among them. To keep a particular file away from sandboxed commands, deny access to it. Because the Read tool runs outside the sandbox, its access to that file depends on your permission rules and permission mode.